A workload on Microsoft Foundry that needs more than 200k tokens of context can use nearly any available Claude model, since a 1M-token context window is the norm there. Two models have to be ruled out for such a workload because their windows stop at 200k tokens: Claude Haiku 4.5 and the deprecated Claude Opus 4.5.